To get `last_name` set to `"Doe"` inside the `data` object of a JSON request body, when no typed field exists for it, describe the location as a path: `data.last_name`. Paths of this kind come from sjson (github.com/tidwall/sjson), and the Anthropic Go SDK for the Claude API accepts them, along with a value, in the request option `option.WithJSONSet()`:

```go
option.WithJSONSet("data.last_name", "Doe")
```

Pass that option on the call whose body needs the nested field.